A connector gives Claude access to a tool that a team already uses, such as a calendar, email, or CRM. Once it is added, Claude can search that app and take actions in it on the user's behalf, which removes the need to copy details between apps. Claude works through the user's account in the connected tool, and depending on the permission setting, it asks for approval before actions such as saving a draft.